**Which changes to `tools` are safe mid-chat and which aren't? Short version please.**

For Claude API models with preserved thinking, such as Claude Mythos 5.2, a replayed `thinking` block must match the prefix that produced it, and that prefix includes the set of `tools`.

Safe (Tier 0, not an edit): putting the `tools` array in a different order, or adding `cache_control` markers. The compared prefix stays the same.

Breaking (Tier 2, fixable): changing which tools are in the set partway through the conversation.

The append-only route is `tool_addition` to add a tool and `tool_removal` to withdraw one, with the tool's entry left in `tools`. Apply this fix once and the break stops.